**Q: Is there a max length for agent names in Claude Code? I generate them with a script and some get absurdly long.**

The maximum is 256 characters, a limit that Claude Code 2.1.292 introduced on October 6, 2026. What happens past the limit depends on where the name appears. An agent name longer than 256 characters is rejected. A `name` longer than 256 characters in a skill or in a plugin file is ignored. A name of exactly 256 characters is allowed, since the rule is "at most 256." Have your script cap the names it generates at that length, and apply the same cap to any `name` values it writes for skills or plugin files.